**If I pick "allow all edits" on a Claude Code permission prompt in VS Code, does that cover deleting files too?**

Yes. Claude Code 2.1.336 changed the "allow all edits" answer on the VS Code extension's permission prompts so that it says it also allows deletes. A permission prompt is the card on which the extension asks you to approve an action, and the wording now tells you that this answer reaches beyond edits.

The same version added a second piece of information to these prompts. When a worktree removal would discard work, the permission prompt warns you before it happens, so you see that consequence while you are still deciding how to answer.